**Q: We run on three clouds. Can one script stamp our Anthropic organization ID on every encryption key the same way?**

No. Customer-managed encryption keys (CMEK) for Claude are tied to your Anthropic organization differently on each provider, and a mistake makes verification fail.

- **AWS KMS:** the `org_uuid` condition in the key policy must list your Anthropic organization ID, which is the UUID without the `org_` prefix.
- **Google Cloud KMS:** the key needs the organization label, with your Anthropic organization ID in lowercase.
- **Azure Key Vault:** the key's current version needs the organization tag.

Your script needs a separate branch for each provider: a policy condition for AWS, a label for Google Cloud, and a tag on the current key version for Azure.